**Rillet and the idea of an agentic ERP**

An ERP, or enterprise resource planning system, is the software in which a company keeps its core business and financial records. Rillet is listed on Claude Marketplace under the label "Agentic ERP" and is marked as powered by Claude. The listing sums the product up in one line: "The agentic ERP built for humans and AI agents to run finance together."

The word "agentic" points to a design difference that the listing draws between Rillet and older systems. Traditional ERPs, it says, were designed solely for humans. Rillet is described instead as built from the ground up for both humans and AI agents to work together, and as "the agentic ERP built for Continuous Close." The close is the accounting process of finalizing a company's books.

That shared arrangement is easiest to see in the close itself. According to the listing, AI agents in Rillet can execute accounting workflows that have multiple steps. The range it gives runs from bank reconciliations (matching the books against bank records) and accruals (recording revenue or expenses before cash moves) to flux analysis (examining how account balances changed between periods). A condition comes attached: this work is done with human review and approval. The agents carry out the steps of the workflow, and the review and the approval belong to people.